**I've been using the Anthropic Terraform provider for a while, and I assume I have to list `experimental-claude-tag-2026-10-21` in `betas` myself before `anthropic_beta_claude_tag_bundle_targets` will work. Correct?**

No, you don't need to list it. The `anthropic_beta_claude_tag_bundle_targets` data source always sends `experimental-claude-tag-2026-10-21` in the `anthropic-beta` header. Its `betas` argument is optional and takes a List of String. Values placed there are sent in addition to two things: that fixed value and the provider's own `betas`. They extend the header without replacing either one. If you leave `betas` out of the data source, the header still carries `experimental-claude-tag-2026-10-21` and whatever `betas` the provider has. The provider, `anthropics/anthropic`, is in public beta.